A team running high-volume extraction on Claude Haiku 4.5 wants its spending forecast to hold after upgrading to Claude Haiku 5.5. The old numbers won't transfer, since identical text comes out about 30 percent longer in tokens under the newer tokenizer, by an amount that varies with what the text contains. To get usable figures, the team should count its prompts' tokens again for Claude Haiku 5.5, rework its cost estimates, and review the `max_tokens` limit set on each request.